**Question: Retention on Claude batch output: the clock starts once processing finishes, right?**

It starts earlier than that. Results from the Claude Message Batches API are available for 29 days after the batch's creation, not 29 days after it ends. A batch created on March 1 has its results available until March 30, however long it took to process.

Processing can last up to 24 hours, so a slow batch leaves you about 28 days between completion and the end of the window. If you need the output for longer, read it during that period and store it in your own system. In the TypeScript SDK, the call that reads it is `client.messages.batches.results(messageBatch.id)`.